A book-editing tool holds a huge manuscript in one conversation. Each follow-up returns a 404, the tool resends everything successfully, and the very next follow-up returns a 404 again.

The tool uses message threads, the beta Claude Messages API feature (header `message-threads-2026-08-12`) that stores a conversation so continue requests carry only new messages. When a continue request fails with 404 immediately after a replay in a new create request, the API might be unable to store that conversation. A very large one is an example. The remedy is to send the conversation without the `thread` field.

The SDK thread helper can make that switch itself. The developer creates it with `unsupported_request_behavior` set to `continue_unthreaded`, and in TypeScript the option is named `unsupportedRequestBehavior`. Without that setting, the helper replays the conversation on every turn.